**Q: My plan is to accept each Zoom webhook the moment it arrives and write it to the queue afterwards. That matches the Zoom plugin's high-volume pattern, doesn't it?**

No, the pattern uses the opposite order. For a webhook processor outage, the High-Volume Meeting Platform use case gives this fallback: "accept only after queue write, use DLQ replay." A webhook counts as accepted only once it has been written to the queue. The second half is DLQ replay, the replaying of events from a dead-letter queue, which is one of the three recovery components along with Retry Workers and the Reconciliation Poller. The use case belongs to the Zoom plugin, a partner-built Claude plugin in Anthropic's knowledge-work-plugins repository.